**`upstream_model` and context window size on a Claude apps gateway**

An alias in the Claude apps gateway's `models` list, the admin-curated model list in `gateway.yaml`, can have an `upstream_model`. Claude Code doesn't read that value when it sizes its context window. If Claude Code doesn't recognize the alias itself, the alias gets its model's window only when the window is corrected separately, using Claude Code's correction for a gateway or custom model ID.